A backend programmer new to a medical software company doubts that an AI assistant can write anything beyond generic code. She would like to know what an experienced colleague in the field observed. Anthropic's case study on Medgate, one of Europe's largest telemedicine providers, quotes a senior developer on Claude Code: "Claude Code understands our healthcare domain complexity." The developer went on: "It generates compliant code, handles medical data validation, and even suggests appropriate error handling for patient-critical scenarios." The remark covers three things: the compliance of the generated code, the validation of medical data, and suggestions for handling errors. It is one unnamed developer's account from a three-month pilot, in which the consultancy OWT also required every pull request to undergo AI-enhanced review before merging.